**Reference: from Google token claims to federation rule settings**

An identity token from the Google Cloud metadata server carries claims, which are signed statements about the workload that requested it. In Workload Identity Federation (WIF) for the Claude API, an Anthropic federation rule compares those claims with its `match` block before an access token is issued. The block should admit only what the use case requires, and four settings accomplish that.

| Token claim | Rule setting | Value to enter |
|---|---|---|
| `sub` | `claims.sub` | The service account's entire numeric unique ID |
| `email` | `claims.email` | The service account's address |
| `aud` | `audience` | The exact audience sent to the metadata server |
| `google.compute_engine.project_id` | `condition` | A project check, on GKE with `format=full` tokens |

The first three rows produce the following block, which names one account through an exact `sub` and contains no `subject_prefix`:

```json
"match": {
  "audience": "https://api.anthropic.com",
  "claims": {
    "sub": "104892101234567890123",
    "email": "inference-worker@my-project.iam.gserviceaccount.com"
  }
}
```

The `audience` value has a counterpart in the workload's token request:

```text
GET http://metadata.google.internal/computeMetadata/v1/instance/service-accounts/default/identity?audience=https://api.anthropic.com&format=full
Metadata-Flavor: Google
```

The two strings must be identical. With the audience pinned, the rule turns away Google tokens that were issued for some other consumer. The `format=full` parameter in the same request makes the token carry `email`.

The fourth row concerns Google Kubernetes Engine (GKE). When the tokens are requested with `format=full`, the rule can add this `condition`:

```text
claims.google.compute_engine.project_id == "my-project"
```

The expression confines the rule to nodes that belong to one Google Cloud project, here `my-project`.